`/analyze`, the question-answering skill of Anthropic's Data Analyst plugin, gives Claude a workflow of six steps in a set order:

1. Understand the question.
2. Gather data.
3. Analyze.
4. Validate before presenting.
5. Present findings.
6. Visualize where helpful.

Validation is the fourth step, so results are checked before they are shared with the user.